# Worked example: four failures in a nightly Claude API job

An invoice-extraction job calls the first-party Claude API with structured outputs, meaning that each request supplies a JSON schema for the response. One night's log shows four kinds of failure.

**Failure 1: status 404.** The body reads:

```json
{
  "type": "error",
  "error": {
    "type": "not_found_error",
    "message": "The requested resource could not be found."
  },
  "request_id": "req_011CSHoEeqs5C35K2UUqR7Fy"
}
```

The API couldn't find what was requested, so there are two things to inspect: the endpoint path and any resource IDs in the URL. Here an ID had lost its last character.

**Failure 2: status 413, `request_too_large`.** The request had more bytes than its endpoint allows. Maximums differ by endpoint, and the Messages API accepts 128 MB. One oversized request has to be split.

**Failure 3: status 409, `conflict_error`.** The request clashed with a resource's current state. Typical reasons are a concurrent modification or a value that must be unique and is already taken. Two workers had changed the same resource, so the fix is to resolve that conflict first and retry afterward.

**Failure 4: status 429 with error code `schema_compilation_rate_limit_exceeded`.** The organization had used up its share of the time for compiling JSON output schemas. The job generated a slightly different schema for every vendor. Two remedies exist, retrying later or sending fewer different schemas, and the team does both by rerunning the failed items in the morning with one shared schema.